**Getting a Go project onto `2026-10-21`**

*Hi all, new to this codebase. My ticket just says "send Claude requests with API version `2026-10-21`". It's a Go service on an older SDK. What do I actually install?*

Upgrade the Anthropic Go SDK to major version 2. Version 2.0.0 is the first release to use `2026-10-21`, because the SDK's major version determines which Claude API version its requests use. The module path for version 2 ends in `/v2`:

```bash
go get github.com/anthropics/anthropic-sdk-go/v2
```

Your imports need the same path:

```go
import (
	"github.com/anthropics/anthropic-sdk-go/v2" // imported as anthropic
	"github.com/anthropics/anthropic-sdk-go/v2/option"
)
```

Check your toolchain as well, since the library requires Go 1.25+. Anthropic's guide "Migrating to API version 2026-10-21" explains how to upgrade.